Every turn started failing for a developer prototyping a recipe-planning agent, right after he restarted his containers from the same window where he had been chatting with the agent. He runs self-hosted Claude Managed Agents on the Docker Compose development stack.

The cause is the shell's environment. To use the `ant` CLI against the local server, he had exported `ANTHROPIC_BASE_URL=http://127.0.0.1:8400` and set `ANTHROPIC_API_KEY` to the server API key. When `docker compose up` runs in that terminal, Compose hands those variables to the server, so the server calls itself instead of the Claude API. A readiness check stuck at `degraded` can be another symptom.

Two terminals prevent this: one for `docker compose` commands, where those variables aren't set, and a second reserved for `ant`. To recover, he runs this in the Compose terminal:

```bash
docker compose up -d
```